If a member belongs to two linked organizations and logs in through SSO, both organizations get their own entry for that login in the Compliance API Activity Feed, alongside the original held for the parent organization. Email-link logins, social logins, and logouts are distributed to the member's organizations the same way. The types involved are `sso_login_succeeded`, `magic_link_login_succeeded`, `social_login_succeeded`, and `user_logged_out`. Only two other groups are ever copied to linked organizations, namely failed sign-ins and security setting changes, and copies exist only for activity from December 2026 onward.